**Troubleshooting Claude Agent SDK configuration**

**The agent follows hooks and permission rules that your code never set.**
Those rules probably come from a settings file such as `.claude/settings.json`, which stores permission rules, hooks and other Claude Code configuration. An Agent SDK agent with default options reads the user, project and local settings files, exactly as the Claude Code CLI does. To skip all three sources, pass an empty list to `settingSources` in TypeScript or `setting_sources` in Python:

```typescript
const options = {
  settingSources: [],
};
```

**A policy still applies with an empty list.**
This is expected. The list governs the user, project and local sources, while some inputs, managed policy among them, load independently of it.

**CLAUDE.md instructions disappeared after you changed the list.**
The same option decides which CLAUDE.md files load, in addition to which settings files load. Check that the list still includes the source whose CLAUDE.md you need.

**A TypeScript agent throws an error at startup after you added a fallback.**
Compare `fallbackModel`, the option that names a backup model, with `model`. In TypeScript, a fallback equal to `model` throws at startup. Name a different model, or several separated by commas:

```typescript
const options = {
  model: "claude-fable-5",
  fallbackModel: "claude-opus-5,claude-sonnet-5",
};
```

Python's `fallback_model` also takes either one model or a comma-separated list of backups. The length of a fallback chain is capped.